**Q: When I give Claude Tag an API key through a connector, does the key get handed into the sandbox where Claude runs commands? And what if Claude tries to call some server I never approved?**

The key is attached outside the sandbox. Claude Tag does channel work in an isolated sandbox, and a component called Agent Proxy injects connector credentials at the network boundary. A request that matches the connector's allowed websites passes with that credential attached, unless a domain entry takes priority, as one can over a federated connection.

As for the unapproved server, a request to a host you haven't allowed is blocked, not sent. When Agent Proxy blocks a request because nothing allows the host, Claude says so in the thread and names the host.